A general counsel receives a drafted argument and wants a quick orientation before reading it: how it fits the case, what it assumes, and whether it runs long.

Output from the brief-section-drafter skill, in the litigation-legal plugin of Anthropic's claude-for-legal repository, is the brief section in house style with verification markers inline. It is prefaced by Drafting Notes, a note to the reviewing attorney that is not part of the brief. The template opens with a work-product header that differs by role, followed by these fields:

```markdown
## Drafting Notes — [Section] — [date]

**Theory tie-in:** [How this section supports the case theory]
**Authorities relied on:** [list — all need Shepardizing]
**Record cites to verify:** [N] flagged inline
**Open questions for the partner:** [anything the draft assumes that should be confirmed]
**Length:** [words/pages vs. house norm]
```

The open-questions field shows her which assumptions need confirming.